With a freshly written Claude prompt in hand, a developer has to decide how thoroughly to check it. The lightest path is a single test followed by acceptance. A middle path is a handful of tests plus adjustments for one or two corner cases. The most thorough path scores the prompt through automated testing and revises it according to objective data, which is the evaluation pipeline approach. These are the three typical choices at this stage.